"Manage edits" is where imported memories are reviewed in Claude's legacy memory experience. When a user pastes text exported from another AI provider and clicks "Add to memory", Claude extracts key information and stores it as individual memory edits, which "Manage edits" displays. The updated memory appears within 24 hours after the import completes. Imports are experimental, may not always be incorporated successfully, and aren't currently available to Enterprise plans on the legacy experience.